To see when a user changed a Claude conversation's settings, check the Compliance API activity feed with `GET /v1/compliance/activities`. The relevant entry names the conversation by its tagged ID in `claude_chat_id`, and its type is `claude_chat_settings_updated`. An excerpt looks like this:

```json
{
  "type": "claude_chat_settings_updated",
  "claude_chat_id": "claude_chat_01HX..."
}
```